Jordan runs growth marketing at a startup and has an idea for more visibility: publish the company's Model Context Protocol (MCP) server five times under five catchy names, plus a tiny extra server that only replies with a promotional blurb.

Both moves count as spam under the moderation policy of the official MCP Registry, which is in preview. The registry removes spam, with particular attention to mass-created servers that disrupt it. Its examples match Jordan's plan closely: one server submitted several times under different names, and a server that does nothing except return a fixed response containing marketing copy. A third example is a description stuffed with marketing copy attached to an unrelated implementation. To stay clear of these cases, Jordan should submit the real server once, with a description that reflects what it actually does.